**Three uses for `disable-model-invocation: true`**

The `disable-model-invocation` field stops the SlashCommand tool from programmatically invoking a Claude Code slash command. The frontmatter reference of the command-development skill, part of the plugin-dev plugin, lists three situations that call for setting it to true. Manual-only commands require user judgment, as in "Approve deployment to production". Destructive operations have irreversible effects, as in "Delete all test data". Interactive workflows need user input, as in this example:

```yaml
---
description: Walk through setup wizard
disable-model-invocation: true
---
```